**If Claude points Grep or Glob at a symlinked folder, what gets searched, and do my deny rules still count?**

Claude Code's Grep and Glob tools follow the link. They search whichever directory their `path` argument resolves to, and Claude Code applies your `Read` deny rules to that resolved directory.

As an example, say `./link` is a symlink to `~/.ssh` and you have denied `Read(~/.ssh/**)`. A Grep call with `path` set to `./link` would be searching `~/.ssh`, so that is the directory held up against the deny rule.

Write these restrictions as `Read` rules. Claude Code accepts a path rule such as `Grep(docs/**)` but doesn't match searches against it, so use `Read(docs/**)` instead.